**Our plugin lives in a big monorepo with all our other code. I assume I need to split it into its own GitHub repo before submitting to Anthropic's directory?**

You can leave it where it is. Anthropic's directory doesn't require a repository dedicated to the plugin. When you submit in the developer portal at claude.ai/directory/manage, enter the plugin's folder as the plugin path, and the directory reads and scans that folder only.

A few things to keep in mind: each plugin folder is a separate submission, the repository and folder can't be changed after you submit, and the repository must be public before the listing goes live.